Amazon Bedrock (bedrock-runtime) supports Enterprise Frontier Safeguards (EFS) for customer traffic in beta on the Messages API with three models: Claude Fable 5.2, Claude Fable 5.1 and Claude Fable 5. No Opus, Sonnet or Haiku model is listed for this platform. EFS for customer traffic is how a company that serves Claude to its own customers gives eligible ones access with safety data in a bucket held by the company or the customer.